Windows users of Claude Desktop on third-party (3P) have to map a network share to a drive letter before attaching it, and shell access depends on when the drive was mapped. A Mac user with files on a network share is in a different position: on macOS, the app treats a network mount as a local folder when the mount is under `/Volumes/`, for example `/Volumes/Shared/Reference`.